`SKILL.md` is the file that a Claude Managed Agents agent reads when a task matches a skill discovered in a mounted GitHub repository. Before that point, the agent sees three things about each discovered skill: its name, its description and its path in the sandbox. On a match it reads `SKILL.md` along with any scripts or resources that the skill ships. The file uses the same format as uploaded custom skills.